A C# or Go service can stream a Claude Messages API request and still finish with the complete `Message` object that a non-streaming call would have returned. The Anthropic SDK names involved are:

| Language | Non-streaming call | Streaming call | Event collector |
|---|---|---|---|
| C# | `client.Messages.Create()` | `.CreateStreaming()` | `.Aggregate()` |
| Go | `client.Messages.New()` | `.NewStreaming()` | `message.Accumulate()` |

In each row, the collector turns the streamed events into the same result as the non-streaming call.